An API failure, a business logic error or an input validation error inside a Model Context Protocol (MCP) tool is reported through the tool result rather than as a JSON-RPC error, with the flag `isError: true` set on that result. The error-handling text of SEP-1303, a Final MCP proposal dated 2025-08-05, groups these three cases as Tool Execution Errors. Because the proposal records only the design as accepted, the current MCP specification and its changelog decide today's requirements.